The address https://www.anthropic.com/claude-mythos-preview-system-card carries the word `preview` where other Claude system card links carry a version number. It points to detailed documentation of a single model, Claude Mythos Preview, with no second model named in the link or the title. The document found there is the Claude Mythos Preview System Card, which the Claude Platform documentation lists among its model cards.